Claude Code shows its interface times in your system time zone unless told otherwise. To read turn duration and transcript viewer times in Dublin time, or in UTC, put an IANA time zone name like `"Europe/Dublin"` or `"UTC"` in the `timeZone` key, available from v2.1.257. Two cases leave the key without effect. A name that Claude Code doesn't recognize makes it use the system zone, and the `timeFormat` preset `"24-hour-utc"` keeps everything in UTC whatever zone is named.

```json
{
  "timeZone": "Europe/Dublin"
}
```